A developer who wants a Haiku-family model with adjustable token spending has exactly one listed option, and the choice of cloud does not limit it. Both Bedrock platforms, Claude Platform on AWS, both Claude Models on Google Cloud offerings and both Microsoft Foundry hostings include it for the Messages API, and the three clouds with Managed Agents lists include it there too. The model is Claude Haiku 5.5, and the feature is the effort parameter.